**I want one usage-reporting script that runs against Claude on both AWS and Google Cloud. Was going to use `/v1/organizations/usage_report/messages`.**

That path would cover just one of your two platforms. It's the usage endpoint of the Usage and Cost API, the legacy API for usage and cost data. It is callable on Claude Models on Google Cloud (Anthropic managed), and it isn't among the endpoints available on Claude Platform on AWS.

Build on the Usage and Cost Analytics API instead, keeping in mind that it's in beta. Its two endpoints work on both platforms:

* `/v1/organizations/analytics/usage`
* `/v1/organizations/analytics/cost`

The script still needs per-platform configuration, because each cloud platform has its own base URL and its own credentials for these requests.